An escape-room company's puzzle generator wants Claude to pick up turns that stop partway. Before the switch is flipped, the lead developer asks two things: what status the capability has, and whether the existing handlers for each kind of stop remain correct.

The capability is Resumable Messages, which is in beta and uses the beta header `resumption-2026-10-08`. Anthropic provides it under the customer's agreement, such as the Commercial Terms of Service, together with the Beta Services section of the Service Specific Terms.

The handlers need review. For any request that enables Resumable Messages, its troubleshooting fixes replace the steps that other features give for the same stop. A handler written from another feature's instructions should be checked against the Resumable Messages fix for that stop and updated before it serves these requests.